`policy.yaml` is the policy file in the NVIDIA OpenShell demo for Claude Managed Agents, found in the anthropics/claude-quickstarts repository under `managed-agents/self-hosted-sandboxes/openshell`. It has three parts. `filesystem_policy` lists the paths a process in the sandbox can open. `landlock` concerns the Linux kernel feature that enforces those paths. `network_policies` holds the rule for what the sandbox may send over the network. OpenShell, an open source runtime for agents, applies the file to the sandbox where each session's tool calls execute.